**Q: We're retiring one event type on our MCP server and adding an optional field to another. Lots of clients are subscribed to both. Do we cut everyone off, or leave them be?**

Treat the two cases differently. In the MCP Events extension (SEP-3415, Final, created 2026-10-05), a server that stops offering an event type, or changes its `inputSchema` or `payloadSchema` incompatibly in place, leaves existing subscriptions without a valid contract. The server SHOULD end them with each delivery mode's termination signal: `notifications/events/terminated` on push streams (long-lived `events/stream` requests) and a `terminated` envelope to webhook subscriptions (callback URLs registered with `events/subscribe`). That covers your retired type.

The new optional field is a purely additive change, and additive changes MUST NOT terminate subscriptions. Those subscribers keep running. Poll clients have no server-side subscription to end.